Priya runs the platform team at a logistics company that already buys its cloud from Google. She wants the AI coding help in her GitLab pipelines to run through that existing Google setup, and she needs to know what to prepare before anyone touches the pipeline file.

Claude Code for GitLab CI/CD, a beta integration maintained by GitLab, can use Google Cloud's Agent Platform as its provider. The job authenticates through Workload Identity Federation, which lets a GitLab CI job impersonate a Google service account using the job's own OIDC token. Three things must exist first:

1. Google Cloud's Agent Platform API, turned on in the GCP project.
2. Workload Identity Federation, configured so that it trusts GitLab OIDC.
3. A service account that holds Google Cloud's Agent Platform permissions.

Once these are ready, Priya's developers can add the Claude job to `.gitlab-ci.yml`.